**Collecting dashboard numbers without exports or copying**

Preparing a team update often means opening several analytics dashboards, exporting reports and copying figures by hand. A product team member who wants to skip those steps can state which metrics are needed and have them extracted from Amplitude, Mixpanel or another analytics tool, then gathered into one summary suitable for Slack or a written update. The product that handles the navigation and extraction is Claude in Chrome, the browser extension open to everyone on a paid plan.